**Finding evidence on the computer itself**

A field technician named Owen is sitting at an editor's computer in a newsroom. The editor works only in the Claude tab of Claude Desktop and has seen no notice, yet Owen suspects that local Claude Code managed settings have displaced the organization's policy.

The device keeps its own record. When Claude Desktop 5.1231.0 or later finds that a limit from the policy is missing on the device, it writes a warning to two places: `main.log` in the logs directory, and the diagnostic report. The warning names the affected session types, the limits that are missing, and the fix.

This matters for the editor's case because sessions in the Claude tab show no on-screen message. Owen opens `main.log` or generates a diagnostic report, reads which session types are affected, and follows the fix that the warning names.